**Why a newly added MCP server appears in only one project**

Suppose you run `claude mcp add` without naming a scope, and the Model Context Protocol (MCP) server loads in the current project but not in your others, and teammates don't get it. Claude Code filed the entry in `~/.claude.json` beneath the project's path, where it is yours alone. This is local scope, which Claude Code applies by default when you don't choose project or user scope.